The marketing coordinator for a dealer group needs a new web page live quickly but fears that faster writing will hurt the site's search ranking. Cox Automotive's managed services platform addressed both points with Claude in Amazon Bedrock. According to Anthropic's case study, the platform cut dealer website content creation time enough to achieve same-day deliverables for blog posts and landing pages while maintaining SEO (search engine optimization) performance. It had generated more than 9,000 client deliverables at the time of the case study. The work runs through Dealer.com managed services, where such posts and pages previously took multiple days to produce manually. Cox Automotive's systems present the generated content to the user for validation and acceptance.